Farmers using a crop-planning service ask broad questions, such as which varieties suit their soil and what seed costs this season. Claude searches the web repeatedly to answer. For the broadest questions, the reply ends before any recommendation, and the developer logs it as a failure.

The field to inspect in the Claude API response is `stop_reason`. Web search, code execution and other server-side tools run on Anthropic's infrastructure, where the API drives them in a server-side sampling loop. That loop has an iteration limit, and reaching it produces `stop_reason: "pause_turn"`.

This value marks an unfinished turn that can be continued with another request. Append the response to `messages` as a new assistant message, unchanged, and send the request again; the server resumes where it left off. Cap the number of resumes to prevent an infinite loop.